**A bake-off that was not apples to apples**

To pick a model for a crossword-clue generator, a developer sends identical prompts to five Claude models with no extra settings and assumes they all ran under equal conditions. They did not, because the `effort` parameter, which steers how much a model thinks, has different defaults on the Claude API.

| Model | Default effort | Thinking |
| :--- | :--- | :--- |
| Claude Fable 5.2 | `high` | Adaptive (always on) |
| Claude Opus 5.6 | `medium` | Adaptive (always on) |
| Claude Sonnet 5.6 | `medium` | Adaptive (always on) |
| Claude Haiku 5.5 | `medium` | Adaptive |
| Claude Sonnet 5 (legacy) | `high` | Adaptive |

Adaptive thinking lets the model decide how much to think; only the first three models carry the always-on label. Setting the same `effort` value on every request removes the mismatch in defaults from the comparison.